Tomás, a field ecologist, is about to paste a season of notes and spreadsheets into Claude. He stops halfway, realizing he has never decided which of his materials he is comfortable handing over, or what role he wants the AI to play in the project.

The Claude Academy course AI Fluency for Scientists (beta) puts these decisions first. Its opening section, "Lay the groundwork," advises that before you give an AI your work, you develop a plan for how you will collaborate with it and decide what data you feel comfortable sharing. Tomás would finish that section understanding different approaches to collaborating with AI and holding his own rules for what to share. The course keeps those rules in a "sharing rules" file from lesson 5, which later exercises attach and follow.